A product manager at a travel booking startup has a test suite that scores his chatbot's answers, but he has two doubts. He does not know whether the scores can be trusted, and he suspects he is paying more per answer than the task requires. Anthropic's eval-audit-and-sweep skill, from the anthropics/cwc-workshops repository, is written for exactly these two needs. Its description says to use it when someone wants to audit the quality and reliability of an existing LLM evaluation suite, or when they want to determine which Claude model and inference parameters give the best quality-per-dollar and quality-per-second for their specific task. The second need is met with a parameter sweep, meaning the existing eval is run across different models and settings so the results can be compared.